A name, a model and one entry in the tools list are enough to define a minimal agent in Claude Managed Agents with Python. The version below keeps the built-in tools on, leaves both web tools off, and applies the `auto` permission policy so that calls can pause for approval. Its model is `claude-opus-5-6`, its toolset type is `agent_toolset_20260401`, and the method that creates it is `client.beta.agents.create`.

```python
import anthropic

client = anthropic.Anthropic()

toolset = {
    "type": "agent_toolset_20260401",
    "default_config": {"enabled": True, "permission_policy": {"type": "auto"}},
    "configs": [
        {"name": "web_fetch", "enabled": False},
        {"name": "web_search", "enabled": False},
    ],
}

agent = client.beta.agents.create(
    name="Coding Assistant",
    model="claude-opus-5-6",
    tools=[toolset],
)
```